An org chart nests employees under managers, but a Claude structured outputs schema should describe it as a flat list where every entry names the one above it:

```json
{
  "type": "array",
  "items": {
    "type": "object",
    "properties": {
      "employee": { "type": "string" },
      "manager": { "type": ["string", "null"] }
    },
    "required": ["employee", "manager"],
    "additionalProperties": false
  }
}
```

A self-referencing definition in `$defs` or `definitions` would draw a 400 error. The Claude API does accept `"$ref": "#"` outside those two keywords, but that acceptance doesn't change the rule: recursive schemas aren't supported. Claude 5.5 and earlier models differ in certain rules.